The security center on Claude Enterprise now lets admins review the security controls for Claude in Excel, Word, PowerPoint, and Outlook. The people given this ability are Claude Enterprise admins, and the action described is reviewing those controls. Anthropic listed the addition in its Claude changelog, naming those four applications.